**`guardrail_trace` in the Claude apps gateway**

`guardrail_trace` is a setting on an Amazon Bedrock upstream (an inference destination) in the Claude apps gateway's `gateway.yaml`. It defaults to false. Set to `true`, it lets you see which Bedrock guardrail filter blocked a developer's request. The key goes beside the `guardrail` block, not inside it. After setting it, restart the gateway, have the developer send the request again, and look up that request's `guardrail.trace` event in the audit log. The gateway server needs Claude Code v2.1.314 or later.

```yaml
upstreams:
  - provider: bedrock
    region: us-east-1
    auth: {}
    guardrail:
      id: gr-abc123
      version: "1"
    guardrail_trace: true
```